Before a review with a couple saving for a lake house, a newly hired planner asks which parts of their financial plan will show up in the prep document, and whether it will tell him what was edited recently.

The `/pre-meeting` skill in Anthropic's Claude for Financial Advisors plugin pulls a short list from the planning platform, for example MoneyGuide. Net worth comes as total, assets and liabilities. The plan's last-updated date comes too. Two items are pulled only when the household has a plan: the probability of success, and each goal with its name, initial expense and start year.

If the couple has a plan with the lake house as a goal, he will see its name, initial expense and start year. The last-updated date will not answer his second question, because it dates the plan without saying what changed in it.